**Fields in, parameters out, and one declaration rule**

A Java developer who already models a function's inputs as class fields can reuse that structure for Claude tool use. Each field defines a tool parameter, and the tool takes its name from the class name in snake case. One condition governs the declaration: tool inputs get deserialized into instances of the class, so the class must be top-level or `static` nested. Non-static inner classes cannot be instantiated by the library doing that work, Jackson Databind (`com.fasterxml.jackson.databind`). The mechanism is the Anthropic Java SDK's automatic derivation of a tool from a class.